**I'm drawing our self-hosted Claude Managed Agents architecture on a whiteboard and want to label every arrow with its credential. Can you fill them in?**

Three arrows need a label, and each gets a different credential:

- **Applications, the `ant` CLI and the admin CLI (`cma-server-admin`) to your server:** the server API key, which authenticates requests to the server.
- **The server (`cma-server`) to your inference provider:** the inference credential, which authenticates the server's model calls.
- **Polling workers to the server:** the environment key, which authenticates one environment's work queue and that environment's sessions.

Workers are the programs that run the agent's shell and file tools in your sandboxes. The inference provider is wherever model calls go, which is the Claude API by default.